**Cloud sessions and `SendMessage` replies**

A Claude Code cloud session, including one that runs on a self-hosted runner, does receive a cross-session message sent from another machine. What it can't do is answer that message with `SendMessage`, the tool Claude uses to write to other sessions. The limit applies even when the incoming message carries a reply address. To see how the cloud session responded, open its transcript at claude.ai/code.